The Code Review Plugin in Anthropic's claude-plugins-official repository gives every issue found in a pull request a confidence score from 0 to 100. Its scale defines five reference points:

- **0**: not confident, a false positive
- **25**: somewhat confident, might be real
- **50**: moderately confident, real but minor
- **75**: highly confident, real and important
- **100**: absolutely certain, definitely real